Turning a user's request into a reusable chat button in Anthropic's email-agent demo begins and ends with the user. Claude starts by asking who their vendors, customers or teams are, what their workflows look like and what changes between executions. It then writes a TypeScript file for `agent/custom_scripts/actions/`, creates it using the Write tool, and makes sure every required parameter is defined. The last step is getting the user's confirmation that the action fits their workflow. This five-step procedure belongs to the action-creator skill in claude-agent-sdk-demos.